The web search toggle and the citations toggle each invalidate two Claude API prompt caches when flipped: system and messages. Web search needs additional care on models with preserved thinking. There, adding the web search tool counts as editing the tools, which invalidates the thinking blocks that come after the edit. A request that includes those blocks again can be rejected with a 400 error. To stay clear of the error, change tools by appending a message to the conversation.